An agent design that expects persistent memory to appear as a mounted directory inside the sandbox won't match how Amazon Bedrock works. For Claude Managed Agents on Amazon Bedrock, a memory store (beta storage for information that outlasts a session) is not exposed as such a directory. Access goes through service-run memory tools. Developers configuring it follow AWS's documentation, which covers setting up those memory tools.